**Q: A plugin looks suspicious and security needs a week to inspect it. I'd like members off it meanwhile, but we may want it back. Options?**

The Claude Enterprise Plugins API gives you two ways to take a plugin away from members while it is under review: a reversible one and a permanent one. The reversible option is for organization-owned plugins, so check ownership first. The plugin's `owner` field reads `{"type": "organization"}` for those, and `{"type": "user", "user_id": "user_..."}` for a plugin in a member's personal marketplace.

If your plugin is organization-owned and may come back after the week, the reversible option fits. Reserve the permanent one for a plugin you've decided to remove for good.